**Clicks that ask a question in chat but not in Cowork**

A finance analyst named Owen is used to clicking inside the quarterly revenue charts Claude draws in chat, after which Claude digs into that quarter. He tries the same click in a Cowork session, and no new question goes to Claude.

These charts are custom visuals, the interactive diagrams and charts Claude builds inline, in beta on web and desktop. In Claude chat, clicking inside a visual sends a follow-up prompt to Claude, for example "drill into Q3." That click-to-follow-up shortcut isn't available in Cowork yet.

In Cowork, Owen can still ask follow-up questions by typing them. To look closer at the third quarter, he types "drill into Q3" as an ordinary message. Custom visuals otherwise work the same way in Cowork, with one more difference: they don't render for others through a share link.